**Bedrock support in the Anthropic Python SDK**

The Amazon Bedrock support in the Anthropic Python SDK grew in three steps. Version 0.56.0, released on 2025-07-01, began inferring the AWS Region automatically. Version 0.88.0, released on 2026-04-01, added authentication with a Bedrock API key. Version 0.91.0, released on 2026-04-07, created the Bedrock Mantle client. The API key and Mantle additions landed six days apart, nine months after automatic Region inference.